Python code that calls Claude in Amazon Bedrock doesn't have to contain a key. After you sign in to AWS, for example through IAM Identity Center (AWS's sign-in service), the credentials from that sign-in are picked up automatically. This is why the line below passes `aws_region` and nothing secret. The automatic lookup is done by the `AnthropicBedrockMantle` client in Anthropic's Python SDK.

```python
from anthropic import AnthropicBedrockMantle

client = AnthropicBedrockMantle(aws_region="us-east-1")
```